**If my app still has to execute `memory` or `bash` calls itself, what's the point of Anthropic publishing those tools for the Claude API?**

The benefit is reliability. These are Anthropic-schema client tools: Anthropic defines the schema, and your application runs the operation, exactly as it would for a tool you designed. You receive a `tool_use` block, do the work, and reply with a `tool_result`.

What changes is how dependably Claude calls the tool. The schemas for `memory`, `bash`, `text_editor`, `computer` and `browser` are trained-in, meaning Claude was optimized on thousands of successful trajectories using those exact signatures. It calls them more reliably and recovers from errors more gracefully than it would with a custom tool doing the same thing. Plan to build the executor either way.